**Setting a specific context window size for a custom deployment in Claude Code**

Behind an LLM gateway or another custom deployment, Claude Code can assume the wrong context window for a model ID, whether or not it resolves that ID to a Claude model. You can state the correct size as a token count, such as 400000, in the environment that launches Claude Code. Check the type of ID first, because the setting works alone in some cases and needs a companion variable in others, depending on whether the ID is recognized, unrecognized, or unrecognized with `[1m]`. The variable is written `CLAUDE_CODE_MAX_CONTEXT_TOKENS=400000`.